Two clues in a Compliance API project response point to a newer kind of project: a `chan_` prefix on the ID and `is_coordinated` equal to `true`. Usage for such a project will not be found in the classic project usage endpoint, which is limited to classic projects. Its daily usage is at `GET /v1/organizations/analytics/projects` in the Claude Enterprise Analytics API. These projects belong to the new projects experience, which both APIs began covering on November 30, 2026, in beta for Claude Enterprise organizations.